**Decision guide: credentials and access for self-hosted Claude Code sessions**

Self-hosted environments run Claude Code cloud sessions on an organization's own hosts, where programs called runners execute them. They are in public beta on Team and Enterprise plans and are off by default. Three mechanisms deal with credentials and access, and each answers a different question.

**Should saved credentials be added to the requests that sessions make?** Use the self-hosted Agent Proxy. The organization runs this proxy in its own network, and it adds credentials from the organization's Claude Tag bundles to sessions' requests. It is the recommended default unless its limits rule it out. The Agent Proxy is in public beta and needs Claude Tag. It also sends request details to Anthropic, and those details can include secrets that sessions send, such as cookies, API keys in headers, and query-string tokens. Weigh that data flow before adopting it. One incompatibility also matters: the runner's `--agent-proxy-url` flag can't be combined with `--proxy-authorization-command` or `--proxy-authorization-file`.

**Should each session receive its own credentials?** Use a wrapper script. Wrapper scripts are one of the ways to customize sessions in a self-hosted environment, and they serve to supply per-session credentials.

**Does an internal service need to know which session is calling before it responds?** Verify session identity. The organization's own services can validate the session token and grant access only after that check.

The first two mechanisms get credentials to a session or onto its requests. The third works on the receiving side, inside the service that the session is trying to reach.